A senior reviewer clicks on the share count in a valuation model and cannot tell where it came from. The person who typed it is away, and the number feeds the final price per share.

The dcf-model skill in Anthropic's financial-services repository requires that every such figure be traceable. Following the xlsx skill, it tells Claude that all hardcoded values in a discounted cash flow (DCF) model, meaning typed-in inputs such as stock price, shares, historical data and assumptions, must carry a cell comment that documents their origin. The comment format is:

```
Source: [System/Document], [Date], [Reference], [URL if applicable]
```

Timing is part of the rule, and the skill marks it as critical: "Add comments AS CELLS ARE CREATED. Do not defer to the end." A model built this way would show the reviewer the document, date and reference on the share count cell.